MIRA, T-Mobile's Claude-powered system for investigating customer issues, cut the time to find the root cause by more than half for straightforward API failures, according to Anthropic's December 17, 2026 article. Because it reduces the time and effort of investigation, MIRA also helps engineers address more issues. These include problems that affect only a small number of people and might otherwise be difficult to prioritize or diagnose.